**Turning several ranks into one score**

To score a document that has been ranked by more than one search system, take its rank in each system, add a constant `k` to that rank, divide 1 by the result, and sum those fractions. Written out, with `rank_i(d)` standing for document `d`'s rank in the i-th ranking system, the calculation is:

```
RRF_score(d) = Σ(1 / (k + rank_i(d)))
```

This is the formula for Reciprocal Rank Fusion (RRF), which Claude Academy's "Claude with Amazon Bedrock" course applies to combine semantic and lexical search in retrieval-augmented generation (RAG).